Mechanics at a tractor dealership ask a chat tool about torque specs, and each question is sent along with the same long service manual. The developer already uses prompt caching, so the repeated manual is read from the cache, and wonders what happens to that part of the bill after leaving Claude Opus 5.

It shrinks. A prompt cache read costs $0.20 USD per million tokens on Claude Fable 5.2 and $0.50 USD on Claude Opus 5. Reading 200 million cached tokens comes to $40 instead of $100. Cache read prices differ by model, so these figures hold for these two models only.

The size threshold stays put: both models have a 512-token minimum for prompt caching. Regular tokens do cost more on Claude Fable 5.2, at $8 input and $40 output per million against $5 and $25, so the estimate needs all three rates.